**Troubleshooting: "Why hasn't my MCP SEP moved?"**

The answers below rest on SEP-3398, the Model Context Protocol (MCP) release cycle proposal accepted on 2026-10-14. A SEP is a numbered MCP proposal, a CM is a Core Maintainer and a WG is a Working Group.

**It has sat in the queue with no review scheduled.**
Check the calendar. The queue takes submissions throughout the year, but scheduled pre-reviews and formal reviews are held within the CM review window. That window runs from 6 months before a release until soft freeze, 2.5 months before it.

**It is not a specification change, so the window should not matter.**
It does matter. All four types use the window: Standards Track, Extensions Track, Process and Informational. What differs is the aftermath. A Process or Informational SEP can take effect once it is accepted and its implementation requirements are complete, and extensions keep their own publication lifecycle. Specification freezes govern the scope of the specification release being prepared.

**It has no sponsor yet.**
Formal review cannot happen until a WG or the CM group sponsors the SEP and a named representative acts for that group.

**It is sponsored, but not accepted.**
This is expected. A sponsor supports bringing the proposal forward, and acceptance takes its own decision.

**It is on the roadmap, but missed the release.**
During planning the CMs propose a roadmap, gather maintainer and WG feedback, and publish priorities for a six-to-twelve-month horizon, with dependencies across WGs and SDKs identified. A place on that roadmap sets review priority. It promises neither acceptance nor a slot in a particular release.